**Signing out in a container that mounts `.credentials.json`**

Signing out of Claude Code inside a container that mounts `.credentials.json` gained wider effects in version 2.1.348, released December 15, 2026. The action no longer stayed inside the container. It also signed out the host machine, and it erased the plugin secrets that the host had saved. The condition for these effects was the mounted `.credentials.json` file.